An online tutoring company has two kinds of users: tutors, who open each lesson, and students, who arrive once it is running. The engineer wiring video into the lesson page wonders whether one credential setting can serve both groups.

It cannot. A Zoom Meeting SDK signature carries a `role` value, and the Meeting SDK Signature Playbook in the Zoom plugin for Claude says `role` must match what the user is doing:

- `0` = join as attendee
- `1` = start as host

The server should generate signatures with `role` set to `1` for a tutor starting a lesson as host and `0` for a student joining as attendee. A mismatch has consequences: the playbook lists generating a signature for role=1 but joining, or vice versa, as a cause of "Invalid signature", and role mismatch as a cause of 4003 Invalid Parameter.